`org_chat_cowork_unified_enabled` is an activity type in the Claude Compliance API, returned by `GET /v1/compliance/activities` as an `OrgChatCoworkUnifiedEnabled` object. It records that the organization's setting for the unified Chat and Cowork experience was turned on. The record has an `actor` field, plus `current_value` and `previous_value`, which are both optional and hold a boolean or null. Its counterpart for turning the setting off is `org_chat_cowork_unified_disabled`.